**Orchestrator backlog series in Claude Code self-hosted environments**

`claude_code_self_hosted_orchestrator_pool_pending_sessions` reports queue depth, and `claude_code_self_hosted_orchestrator_queue_circuit_broken_sessions` is the series to alert on when it rises above zero. Together they cover backlog monitoring in Prometheus for a Claude Code self-hosted environment (public beta on Team and Enterprise plans). The word `pool` in the first name refers to the environment. Like the other `orchestrator_*` series, these exist only on environments running the on-demand orchestrator, the optional process that starts runners as sessions queue.